# Worked example: memory across two Claude Cowork projects

Maya keeps two classic projects in Claude Cowork, each a workspace for related tasks. One is called "Newsletter" and the other "Garden Plans".

**Setup.** For "Newsletter", she writes instructions asking for a friendly tone and short paragraphs, and these guide Claude on all tasks in that project. She adds a local folder of drafts as context; linking a chat project or pasting a URL were her other options. She also sets up a scheduled task, a recurring job that belongs to this project alone.

**Within a project.** While running a task in "Newsletter", Maya explains who her readers are. Memory is enabled for Cowork projects, so Claude can remember that context and apply it to future "Newsletter" tasks.

**Between projects.** She switches to "Garden Plans". The reader description isn't carried over, because what Claude learns in one project doesn't pass to other projects.

**Between a project and ordinary chats.** This boundary works differently. A Cowork project shares memory with chats outside of projects. Maya prefers "Newsletter" to stand on its own, so she opens the project's page and turns off "Use account memory" under Memory.

**After a move to her account.** Maya originally created "Garden Plans" from a folder on her computer, and Claude Desktop later moves it to her Claude account. Its name, description, and instructions go along, Google Drive links included. A copy of its memory goes too, since memory is on for her account; that copy depends on memory being on. Had the project been linked to a project in Claude, the description and instructions would have gone into the linked project instead.